Setting up customer-owned storage for Sealed Safety Data requires that your organization first have access to the Enterprise Frontier Safeguards (EFS) beta. To find out whether it does, look for EFS listed with a **Configure** button in the Claude Console. The place to look is the Programs page, whose address is platform.claude.com/settings/programs.